**Stale and missing sources in the Claude for Manufacturing freshness banner**

The freshness banner, the "Sources" table that opens export-based pages in the Claude for Manufacturing plugin, lists problem sources first. A stale or missing source takes a `--critical` or `--warn` status pill. The style guide also says never to render the banner empty: a source that could not be read "is a row with a status, not an omission." Its example puts this row at the top:

```html
<tr>
  <td>Inspection export</td>
  <td class="num">Aug 14</td>
  <td class="num">Aug 1–14</td>
  <td><span class="status status--critical">19 days stale</span></td>
</tr>
```